Priya maintains an inventory system for a small chain of bike shops. Her week splits into pieces that feel unrelated: on Monday she sketches how a new returns feature should work, by Wednesday she is writing it, on Thursday she hunts a bug in the totals, and on Friday she gets it out to the shops. She wants AI help that covers the whole arc instead of one tool per stage.

Claude Code fits that need. It is Anthropic's product for building software with Claude, and it spans all four stages of her week: planning, writing, debugging, and shipping. It is meant to work wherever she already codes. Priya can bring Claude Code in on Monday's design discussion and keep using it through Friday's release.